**To keep things accurate, my loop subtracts used tokens from `task_budget.remaining` on every follow-up request. Now my prompt cache hits are gone. Related?**

Yes. With task budgets (beta, Claude Messages API), each changed `remaining` value invalidates any prompt cache prefix that contains it.

The bookkeeping is also unnecessary. The server injects a countdown marker showing the tokens left in the agentic loop on each request, and that marker does not match across requests. To preserve caching, set the budget once on the initial request and let Claude self-regulate against the server-side countdown, without mutating the value client-side.

If you resend the full uncompacted history, omit `remaining`. It is meant for carrying the budget over when your own code compacts or rewrites the history, and you update it only when you replace history that way.